Tracking a Bitly link from Claude is served by a group of analytics tools whose names refer to metrics, clicks, places, devices and referrers. Two names are general: `link_metrics` and `link_clicks_summary`. Two are geographic: `link_countries` and `link_cities`. One, `link_devices`, mentions devices, and the last two, `link_referrers` and `link_referring_domains`, mention referral. All seven are part of the Bitly plugin in the Claude marketplace.